A process engineer at a multi-plant company asks a simple question before using a new assistant: if it is linked to everything, will it show her material that her own account can't open?

At TAMKO Building Products, CEO David Humphreys says the answer is no. He described the roofing manufacturer's setup as "secure by design, so Claude can only see what the employee using it can already see." What Claude can reach therefore depends on who is using it.

The body of information involved is large. Behind TAMKO's connections between Claude and its systems sits a single knowledge base that spans every plant. It holds about 350,000 sensor tags and 47,000 documents, by the figures Humphreys gave to Anthropic.